Priyanka, a DevOps engineer at an insurance company on Claude Enterprise, wrote a script that removes outdated Plugins. It works on most of them, but one request keeps coming back with HTTP 400. That Plugin is kept in sync from one of her team's repositories.

Where the Plugin comes from explains the error. The Plugins API's Delete Plugin endpoint, `DELETE /v1/organizations/plugins/{plugin_id}`, deletes only Plugins that sit in a `manual` marketplace. For a Plugin synchronized from a repository, the endpoint answers with a 400.

To get rid of the synchronized Plugin, Priyanka removes it from the repository itself. Her script should keep sending delete requests only for Plugins in a `manual` marketplace and leave repository-synchronized ones to a change in the repository.